**Questions to Settle Before Connecting Oak National Academy to Claude**

A teacher or school deciding whether to use the Oak National Academy connector, which lets Claude draw on Oak's resources for England's national curriculum, can work through four questions. The answers come from Oak's listing in the Claude marketplace.

*Who is behind the content?* Oak National Academy is an independent body. It is publicly funded, and its sponsor is the UK Department for Education.

*Do the resources cost anything, and can they be changed?* Oak describes itself as completely free to use. Each of its resources may be used and adapted for pupils without charge. One condition applies: the content falls under the Open Government Licence v3.0, and attribution to Oak is required. A teacher who reworks an Oak resource for a class should therefore credit Oak.

*What happens to personal information?* Under the heading "Safe and in your control," Oak says that it does not store your personal data or your pupils' information through this connection. That statement is Oak's own and concerns what Oak stores through the connection.

*Is everything Oak publishes reachable from Claude?* Not quite. Copyright and licensing restrictions keep a small amount of Oak's content out of the Claude connector. Anyone who cannot find an item through Claude can explore the full library at thenational.academy.